`vault_credential.refresh_failed` is the Claude Managed Agents webhook type that fires when an MCP OAuth vault credential fails to refresh. The payload names the credential in `data.vault_credential_id`. In this Python SDK handler branch, `event` is the value returned by `client.beta.webhooks.unwrap()` and `alert_oncall` is your own function:

```python
data = event.data
match data.type:
    case "vault_credential.refresh_failed":
        alert_oncall(data.vault_credential_id)
```